Three status codes matter to a script that signs a Claude Enterprise member out after a device is lost. A 200 is the result to wait for. A 503 means the script should send the request again and keep doing so until that 200 arrives. A 400 can come with `cannot_sign_out_primary_owner`. One check precedes all of this: email lookups also match variants of an address, so the returned member must be verified before their `id` is used in the Admin API's beta `POST /v1/organizations/users/{user_id}/sign_out`.